**Why some terminals stay silent when Claude Code finishes**

Getting no alert at all when Claude completes a task is the default in most terminals. Without configuration, Claude Code sends nothing to any terminal other than Apple Terminal, Ghostty, Kitty, and iTerm2. Apple Terminal may receive a bell character, depending on its profile. A desktop notification goes by default only to a terminal that Claude Code detects as Ghostty, Kitty, or iTerm2. An iTerm2 user who sees nothing may still need to enable iTerm2's own alert settings, since the notification stays hidden until those are on.